`claude_science_local_execution_enabled` is a settings update type in the Claude Compliance API. It appears in the `updates` array of a `ClaudeOrganizationSettingsUpdated` activity returned by `GET /v1/compliance/activities`. The entry records a change to the organization setting that lets members have Claude Science run code on their own computer, where the code runs in the Claude desktop app's virtual machine. Its optional `current_value` and `previous_value` are each a boolean or null.